To learn whether Claude has started, finished or skipped reviewing a pull request with Code Review in Claude Code, read the title of the check run named **Claude Code Review**. Troubleshooting begins there because the title tracks the review's progress. A review that hasn't begun yet or is still running needs nothing from you except waiting for a new title. In that state the check run reads **Code review queued...** or **Code review in progress...**.